# Design note: sizing a long report job for Claude Opus 5.6

**Task.** Read a 400k-word text collection in one request and write a long report from it.

**Does the input fit?** Claude Opus 5.6 has a 1M-token context window. It also accepts images, though this job is text only. The current tokenizer, introduced with Claude Opus 4.7, maps 1M tokens to about 555k words or 2.5M Unicode characters, which puts the collection near 720k tokens. The ratio for models before that tokenizer, about 750k words per 1M tokens, would have predicted roughly 533k and underestimated the input.

**How long can the report be?** The synchronous Messages API caps Claude Opus 5.6 output at 128K tokens. The Message Batches API offers up to 300k output tokens through the `output-300k-2026-03-24` beta header for Claude Opus 5.5, Opus 5, Sonnet 5.5, Sonnet 5, Haiku 5.5, Opus 4.8, Opus 4.7, Opus 4.6 and Sonnet 4.6. Opus 5.6 is absent from that set, so the design plans for 100k output tokens.

**Cost.** At $4 per million input tokens and $20 per million output tokens, the request costs about $2.88 + $2.00 = $4.88. Sending it through the Batch API halves both parts, for about $2.44.

**Alternatives.** Claude Fable 5.2 ($8 / $40, Moderate latency), Claude Sonnet 5.6 ($2 / $10, Fast) and Claude Haiku 5.5 (from $0.10 / $0.50, Fastest) have the same 1M context and 128K synchronous output as Opus 5.6, which is rated Moderate. Of these three, only Haiku 5.5 is listed for the 300k header. Actual latency depends on prompt length, output length and thinking effort.